**Q: Ontra plugin for Claude: how long is setup, and what do I sign in with?**

About a minute, according to Ontra's listing in the Claude marketplace, and you use your own Ontra credentials. The setup is for the Ontra MCP Server, which lets you query Ontra data directly from Claude and other AI tools. The listing describes the process as "a quick OAuth flow with your Ontra credentials", OAuth being the sign-in and authorization step that links the AI tool to Ontra. The one-minute figure is the listing's approximation. The marketplace page has an "Add to Claude" link, which opens in a new tab.